Nikhil edits a policy newsletter and has an agent draft short summaries. His technical assistant closes out each session and then opens the output by hand to note whether the task was met.

The closing call already returns evaluation records. Archive Session, the Claude Managed Agents beta endpoint `POST /v1/sessions/{session_id}/archive`, responds with a session that has an `outcome_evaluations` list. Each entry has type `outcome_evaluation`, and the example response shows this one:

```json
{
  "completed_at": "2026-03-15T10:02:31Z",
  "description": "Produce a 2-page summary as summary.md",
  "explanation": "All five sections present with inline citations.",
  "iteration": 0,
  "outcome_id": "outc_011CZkZRSw2kEfs6ncTVmjxP",
  "result": "satisfied",
  "type": "outcome_evaluation"
}
```

The fields are `outcome_id` (prefixed `outc_`), `description`, `explanation`, `iteration`, `completed_at` and `result`, for which `satisfied` is one example value. The assistant can copy `result` and `explanation` into Nikhil's tracking sheet.